The high-resolution image tier is the one Claude Haiku 5.5 uses for image input. It downscales an image that exceeds 2,576 pixels on the long edge or 4,784 visual tokens. Claude Haiku 4.5 and earlier Haiku models are on the standard tier, whose thresholds are 1,568 pixels on the long edge or 1,568 visual tokens. Large images can therefore cost more after a migration: at 2,000 by 1,500 pixels, an image uses about 2.5 times as many visual tokens on Claude Haiku 5.5 as on Claude Haiku 4.5.